The pods of an airline's delay-notice composer run on Azure Kubernetes Service (AKS) with a Claude API key mounted as a secret, and the team wants Azure identity to replace it. For workloads in AKS pods, the Microsoft Entra route into Workload Identity Federation (WIF) is Entra Workload Identity. It federates a Kubernetes service account with a user-assigned managed identity. Kubernetes then projects a service account token into the pod, and the environment variable `AZURE_FEDERATED_TOKEN_FILE` holds the file's path. The signer of that token is the AKS cluster's OpenID Connect (OIDC) issuer, which means Entra did not issue it. On this path the pod first redeems it with Entra for an Entra-issued access token, and that second token is what gets exchanged at `POST /v1/oauth/token` for an Anthropic access token.